When a Claude Code agent proxy credential was created under the per-channel Slack permission `claude_tag_channel:manage`, the Compliance API feed can show which custom roles granted that permission, as IDs such as "rbac_role_01HX...". Two situations produce an empty list. In one, the actor held the organization-wide Claude Tag management permission (`via_full_manage` true). In the other, an owner or admin had assigned the actor directly as channel manager (`via_account_assignment` true). The list is `granting_role_ids`, inside `authorization_basis` on `ccr_agent_proxy_credential_created`.